**Q: I'm building on the Zoom Contact Center Android SDK. Does the Zoom plugin for Claude have anything on Android bugs, or is it only for planning integrations?**

It covers debugging too. The Zoom plugin, a partner-built Claude plugin in the anthropics/knowledge-work-plugins GitHub repository, keeps an Android troubleshooting guide inside its contact-center skill. The guide takes five common problems with the Zoom Contact Center Android SDK and gives each one a cause and a fix:

1. The SDK works inconsistently across screens.
2. `NoClassDefFoundError` or viewBinding errors appear.
3. The video or chat UI does not open.
4. Events do not fire.
5. A rejoin link opens the browser but not the app.

The file sits at `partner-built/zoom-plugin/skills/contact-center/android/troubleshooting/common-issues.md` in that repository.